"If I send this reminder fifty times, do I pay for fifty copies on the last request?" The question comes from a developer of a crossword-app build agent on Claude Fable 5.1, who is estimating costs before adding a per-round reminder to batch tool calls.

The answer is no, provided the reminder is a turn-scoped system message: a `role: "system"` entry with `clear_at: "next_user_message"`, available in beta under the header `mid-conversation-system-clear-at-2026-08-21`. The Claude API clears each copy once a later user message follows it. A cleared copy still occupies its slot in the `messages` array, yet the model never sees it and it costs no input tokens. On the fiftieth round, Claude Fable 5.1 reads only the most recent copy. The forty-nine old ones should stay untouched, since deleting them would invalidate the thinking blocks that came later.